**Predefined and inline agents in Claude Managed Agents**

Predefined agents and inline agents are the two kinds of helper agent in multiagent orchestration for Claude Managed Agents (beta). Every subagent, meaning an agent that the session's agent delegates a task to, is one or the other. The same is true of every agent in a workflow run, which is the background execution of a program that runs many agents. Both kinds work under the `subagents` setting and under the `workflows` setting of a `multiagent` block with type `multiagent_20261001`, a type that Amazon Bedrock does not offer.